A developer building an internal directory of claude.ai conversations wants each row to be clickable. His first attempt glues the chat's ID onto the end of the claude.ai address by hand.

The Compliance API's List chats endpoint, `GET /v1/compliance/apps/chats`, makes that unnecessary. Each chat in the `data` array includes `href`, a string containing the URL to view the chat in claude.ai. A sample chat shows why string-gluing is a poor substitute:

```json
{
  "id": "claude_chat_abc123",
  "name": "Product Requirements Discussion",
  "href": "https://claude.ai/chat/abcdef01-2345-6789-abcd-ef0123456789"
}
```

In this sample the URL ends in a UUID, which differs from the `id` value `claude_chat_abc123`. He should store `href` alongside the other metadata and use it as the link target exactly as returned, with `name` as the link text.